A consultancy deploys the same maintenance-manual search assistant into each client's Azure subscription through Microsoft Foundry, using Claude Opus 4.5. One airline client has been live for months, and a rail client has an empty subscription with a launch planned for early February 2027. The project manager writes one deadline for both.

They have different deadlines. The November 23, 2026 notice gave Claude Opus 4.5 (`claude-opus-4-5-20251101`) a later retirement date on Microsoft Foundry, February 22, 2027, only for Azure subscriptions that sent requests to the model before January 22, 2027. Other subscriptions kept the standard date of January 22, 2027.

The airline's subscription qualifies for February 22. The rail subscription doesn't if it sends nothing before January 22. The recommended replacement is `claude-opus-5-6`, or `claude-opus-5-5` when the organization can't meet Claude Opus 5.6's data retention requirement.